Traces from the single-agent-loop-kit support-desk example showed a median of 2,674 input tokens for one subagent and 1,056 for another. The first, returns, runs a fixed procedure and a policy across three API calls, and the audit of 2026-10-08 found nothing in it that needs a context of its own. The second, account, amounts to a two-line prompt sitting over three API calls. For each of them the audit's plan, PLAN.md, records the verdict "fold", meaning the work goes into the main agent, and rates its confidence high.